**A colleague created our Claude Platform on AWS workspace and then went on leave. Where can I look up its ID, and does one workspace cover all our regions?**

The ID appears in two places: under **Workspaces** in the Claude Console, and in the **Workspaces** section of the Claude Platform on AWS service page in the AWS Console. It has the form `wrkspc_` followed by an alphanumeric identifier.

One workspace doesn't span regions. Each is bound to a single AWS region, so note that region along with the ID when you configure a client. The workspace itself is created from the AWS Console once account setup is complete.